**Q: Kubernetes probe for the MCP Inspector web UI. Which path, and do I have to inject the session token?**

Point the probe at `/healthz` on the MCP Inspector's web port and use a `GET` request. That endpoint is open without a token, so the probe needs no credential. Its response is only this body:

```json
{"status":"ok"}
```

The same endpoint serves any external orchestrator, so a Docker Compose `healthcheck` can call `GET /healthz` in the same way as a Kubernetes probe. It lives on the web port, and the Inspector's `--cli` and `--tui` modes run no web server.